**Build a worker or reuse one?**

Whether you write the code that serves a Claude Managed Agents self-hosted sandbox (beta) depends on your platform. Users of Claude Models on Google Cloud (Anthropic managed) implement their own process against the Environments Work endpoints. Teams using a sandbox provider such as Modal, Cloudflare or Daytona can follow that provider's platform guide. For a finished implementation, the Go, TypeScript and Python SDKs and the `ant` CLI each include a prebuilt environment worker, the process that runs tool calls on your infrastructure.